**I'm writing a parser for the workspace rate limits response. What shape comes back?**

The Claude API's beta List Workspace Rate Limits endpoint (`GET /v1/organizations/workspaces/{workspace_id}/rate_limits`) returns an object with `data`, an array of `BetaWorkspaceRateLimit` entries, and `next_page`, a pagination cursor or `null`. There is one entry per rate-limit group. Each has `type` (always `"workspace_rate_limit"`), `group`, `limits`, `models`, `rate_limit_id` and `workspace_id`. With placeholder values:

```json
{
  "data": [
    {
      "group": {
        "id": "id",
        "display_name": "display_name",
        "type": "model_group"
      },
      "limits": [
        {
          "org_limit": 0,
          "source": {
            "type": "workspace"
          },
          "type": "type",
          "value": 0
        }
      ],
      "models": [
        "string"
      ],
      "rate_limit_id": "rate_limit_id",
      "type": "workspace_rate_limit",
      "workspace_id": "workspace_id"
    }
  ],
  "next_page": "next_page"
}
```

By default only groups with at least one workspace-level override appear.